**Q: My `customHeadersHelper` script exits cleanly and prints valid JSON with an `Authorization` header, but Claude Code treats it as a failure. Why?**

The `Authorization` header is the cause. `customHeadersHelper`, available in Claude Code v2.1.341 or later, runs your command to generate extra HTTP headers, and certain header names make the run count as failed. Those are `Authorization`, `Host`, `x-api-key`, and anything matching `If-*` or `anthropic-*`.

A run also fails if the command exits with a nonzero code or takes longer than 30 seconds. These are examples of failure conditions, not necessarily every one. A header with its own name, such as `X-Workspace-Token`, stays clear of those restricted names:

```json
{"X-Workspace-Token": "abc123"}
```